**Anthropic API connections through the self-hosted Agent Proxy**

Claude Code's self-hosted Agent Proxy decrypts Anthropic API connections, including model calls, claude.ai connector calls, and the session's transcript. It can forward these without a separate check, the request description normally sent to Anthropic first. On some API routes, model calls among them, it redeems the runner's or session's token for the Anthropic token, which the API accepts directly. If a session's tokens also work without the proxy, as on a runner that registers directly, the proxy checks each API connection and can then pass it through undecrypted.